**Q: Before a Claude Managed Agents workflow runs agents in parallel, must I create a session thread for each one?**

You don't create them. The server makes the session threads for a run's agents as the workflow needs them, and each agent works in a thread of its own.

Running many agents at once is called *fanning out*. In dynamic workflows (beta), the workflow is a program written by the session's agent, and that program can fan out within a phase, which is a named stage of the run. Picture a phase called "Read the contracts" in which three agents read at the same time, each on a separate thread.